sentry-mcp is an existing MCP (Model Context Protocol) server that can be connected to Claude Code through Claude Code's built-in MCP client. It links Claude to Sentry, and with it Claude can automatically discover and fix bugs that have been logged there. MCP servers such as this one are added to Claude Code with the `claude mcp add` command.